A Claude Security scheduled scan in GitHub Actions writes its report to the job summary and includes no suggested fixes. If a finding is a hard-coded credential, the summary gives only each finding's place, severity and CWE. The scan can set aside folders with no product code, such as tests, and the report's Coverage section names them. To track findings as alerts, the plugin's CI guide says to add code scanning.